A `null` value in `fallback_credit_token` is expected when a refused Claude request had `resumption` turned on, and such a request isn't allowed to send that parameter either. The saving offered by the fallback credit beta isn't lost, however. To move the conversation to another model at the same reduced cost, the application retries with the resumption token, which is how Resumable Messages delivers an identical credit.